Resumable Messages (beta) changes how `max_uses` works on the Claude Messages API advisor tool, which is also in beta. Normally `max_uses` caps how many times the executor model consults the advisor model over an entire turn. When a turn is resumed with a resumption token, the cap applies to each request instead. The turn as a whole can therefore make more than `max_uses` advisor calls.